The HR coordinator who posts each new edition of a school network's staff handbook wants a last list to tick off before it goes live. The handbook-updates skill in Anthropic's employment-legal plugin ends its output with one, under the heading "Ready to publish":

```markdown
- [ ] Cross-references updated
- [ ] State supplements updated
- [ ] [If benefit reduction: notice/consideration addressed]
- [ ] Version number and date updated
- [ ] Acknowledgment process (if required)
```

The first two items follow from the skill's search for references to the changed policy and its review of state supplements. The third applies only when a benefit is being reduced, since the skill notes that some states treat handbook policies as contractual. The acknowledgment item applies if required, and the skill itself does not track acknowledgments.